**Decision guide: where a Zoom request goes in the Zoom plugin for Claude**

The partner-built Zoom plugin (GitHub repository anthropics/knowledge-work-plugins) splits Zoom work among several skills and servers. Its `zoom-mcp` skill sets out these routes.

**The workflow has not yet been designed or set up.** Start with `design-mcp-workflow` or `setup-zoom-mcp`. The `zoom-mcp` skill prefers those first and is itself marked `user-invocable: false`.

**The question concerns tool-based access to meetings, recordings, meeting assets or transcripts.** This belongs to `zoom-mcp`, whether the work is planning or troubleshooting. The skill supplies details of the tool surface, auth expectations and constraints specific to MCP.

**A meeting must be created, updated or deleted.** Use the plugin's `rest-api` skill, which covers Zoom's REST API. According to `zoom-mcp`, the current Zoom MCP tool surface exposes no deterministic tools for creating, updating or deleting meetings, so explicit meeting CRUD (create, read, update, delete) operations are routed to REST.

**The request is about Whiteboard.** Send it to the dedicated `zoom-mcp/whiteboard` skill, because Whiteboard has an MCP endpoint separate from the Zoom MCP endpoint.

**The request is to create or fetch a Zoom Doc.** Use the dedicated Docs MCP server, `zoom-docs-mcp`. Its recommended Streamable HTTP endpoint is `https://mcp.zoom.us/mcp/docs/streamable`, and its SSE fallback is `https://mcp.zoom.us/mcp/docs/sse`.